**What does `test_mcp_calculator.py` cover in the Claude Agent SDK for Python's end-to-end tests?**

The `e2e-tests/` README describes it as testing MCP (Model Context Protocol) integration with calculator tools, and it lists six tests. `test_basic_addition` verifies that the add tool executes correctly, and `test_division` tests division with decimal results. `test_square_root` validates square root calculations, while `test_power` tests exponentiation. The last two go beyond a single calculation: `test_multi_step_calculation` verifies that multiple tools can be used in sequence, and `test_tool_permissions_enforced` ensures that the permission system works correctly. Like the other end-to-end tests, they run against the actual Claude API.